**Q: I've used a few AI chatbots at work, and my impression is that Anthropic pitches Claude Cowork as different because it handles the work and not only the reply. Have I got that right?**

Yes. Anthropic's Claude Cowork product guide says Claude Cowork is "built for the work, not just the answer." The guide sets this against most AI tools, which it calls conversational. With those, according to the guide, you type a question into a chat window and get a response, but converting that response into something usable, such as a deck, a doc, a spreadsheet or a sent email, is still your job. Claude Cowork targets that leftover step by reading and writing files, using connected work apps, and running multi-step tasks.